omitly-redaction is part of the Omitly plugin for Claude and has two described uses. It checks a local PDF for sensitive content that is still exposed or recoverable before the file leaves the machine. It also re-checks a PDF that has already been "redacted", a word that Omitly's marketplace listing places in quotation marks. The listing's examples are PDFs with black boxes, PDFs with black bars, and PDFs redacted in Preview or Acrobat.